Aisha's laptop was issued with a hostname made of letters and digits that mean nothing to her. Her Claude Code Remote Control sessions all start with that string, and she struggles to recognize which ones belong to her mobile app project.

When no explicit name is provided, Claude Code generates a Remote Control session name with a prefix that defaults to the machine's hostname, giving names like `myhost-graceful-unicorn`. The variable `CLAUDE_REMOTE_CONTROL_SESSION_NAME_PREFIX` replaces that prefix:

```bash
export CLAUDE_REMOTE_CONTROL_SESSION_NAME_PREFIX=mobile-app
```

Adding the line to `~/.zshrc` or `~/.bashrc` sets it for every session. For a one-off, the `--remote-control-session-name-prefix` CLI flag sets the same value for a single invocation. The prefix only affects auto-generated names, so a session that Aisha names explicitly does not receive it.